**Q: We prototyped dynamic workflows on the Claude API and may move to a cloud platform later. Would we lose the feature, or would its status change?**

You keep it on two other platforms, and the status stays the same. Dynamic workflows in Claude Managed Agents, which let an agent write a program that runs many agents and combines their results, are supported in three places:

| Platform | Status |
| --- | --- |
| Claude API | Beta |
| Claude Platform on AWS | Beta |
| Claude Models on Google Cloud (Anthropic managed) | Beta |

A move among these three won't take the feature out of beta. In each case the API is Managed Agents, all models are supported, and the required beta header is `managed-agents-2026-04-01`.